Priya, a backend developer, updated Claude Code through npm on her Mac, and npm finished without complaint. Running `claude` now prints `Error: claude native binary not installed.` A teammate on Windows has a related symptom: his shell reports that it can't run the file at all.

Both should first check which npm they have:

```bash
npm --version
```

A version starting with `12` identifies the cause. Claude Code's npm package relies on a postinstall step, a script that runs after the download and puts the native binary in place. npm 12 skips that step unless the npm config allows it. Priya can fix this by switching to Claude Code's native installer or by allowing the step in her npm config. With any other npm version, she should check the other causes, such as disabled optional dependencies or disabled install scripts.